Which secrets belong on the deployment checklist? An auction house's PHP lot-description writer runs in three places: against the Claude API, on Amazon Bedrock and on Microsoft Foundry. The operations engineer assumed that one variable would serve all three.

Each client in Anthropic's PHP SDK looks somewhere different:

- `Anthropic\Client`, for the Claude API, reads `ANTHROPIC_API_KEY` from the environment or another configured credential such as an `ant auth login` profile.
- `Foundry\Client`, for Microsoft Foundry, reads its key from `ANTHROPIC_FOUNDRY_API_KEY`.
- `MantleClient`, for Amazon Bedrock, reads AWS credentials from the environment.

The Bedrock deployment also needs a build step, because reading those AWS credentials depends on an extra package:

```bash
composer require aws/aws-sdk-php
```

The checklist ends up with three separate entries, one per environment, and the Bedrock entry includes that Composer command.